The Usage divider on the Claude for Government Analytics page marks where the selectable time window takes effect. Everything below it is scoped to the window that the viewer chooses, from 24 hours to 90 days. The figures there are requests, input tokens and output tokens, plus estimated spend, which appears only in the self-managed view (Self-managed tiers).